**Does the Claude thinking titles beta run on Microsoft Foundry and Google Cloud, or only on Anthropic's own API? We also have Claude Sonnet 4.6 on Bedrock.**

Thinking titles, the status lines streamed while Claude reasons, are in beta on all of these:

- Claude API
- Amazon Bedrock
- Claude Platform on AWS
- Claude Models on Google Cloud, both Anthropic managed and Google managed
- Microsoft Foundry

Your Bedrock deployment needs a check. On the `bedrock-runtime` endpoint, Claude 4.6 and earlier models, Claude Sonnet 4.6 among them, might reject the `thinking-display-titles-2026-12-01` header with a 400 error. If that happens, drop the header and choose a `thinking.display` value other than `"titles"`.